Before building a museum audio-guide script generator, a developer wants to try several examples from the Claude docs. She wonders how much of each one she must rewrite to use her own credentials.

Very little needs changing for three kinds of example: SDK samples, CLI samples, and cURL samples that send the `x-api-key` header. All of them read the `ANTHROPIC_API_KEY` environment variable, so she sets it to her Developer API key, the secret created in the Claude Console.

One condition adds a step. A key scoped to the organization works in several workspaces, so every Claude API sample run with it has to name a workspace through the `anthropic-workspace-id` header. In the Python SDK, a client can carry it for all requests:

```python
workspace_client = Anthropic(
    default_headers={"anthropic-workspace-id": "wrkspc_01AbCdEfGhJkLmNpQrStUvWx"},
)
```

With a key scoped to one workspace, setting the variable is enough.